"I already ticked this yesterday," says an admin at a software consultancy. Yesterday she configured the workspace for an internal timesheet helper. Today, on the workspace for a release-notes drafter, the same mandatory box about health information is back.

The repeat is expected. She is turning on Enterprise Frontier Safeguards (EFS), in beta on Claude Platform, and some organizations that already have EFS access get one extra step. It applies when the organization has both a Legacy Zero Data Retention (ZDR) arrangement and a Business Associate Agreement (BAA) with Anthropic. For these organizations, the Claude Console shows a required checkbox about protected health information (PHI) each time EFS is turned on for a workspace.

EFS is not a HIPAA-eligible service and is not covered under the BAA. PHI must not be sent to a workspace that uses EFS, and a workspace that handles PHI must not be moved to it.